**Q: As a Box admin, I'm guessing that once the Claude connector is on, users get every tool, binary file uploads included, with nothing more from me. Correct?**

Not quite. Administrators manage which tools of the Box connector for Claude are available, so that decision stays with you. Binary files need a specific step: uploading or downloading them requires an administrator to enable the relevant Box MCP Server tools. Beyond tool availability, the Box permissions and governance controls your organization already has in place continue to apply when Claude uses the connector.